The purchasing head at a bakery chain asks in-house counsel whether one slightly off-spec flour delivery, under a contract for deliveries through the year, lets the company send it back and cancel the rest.

Anthropic's claude-for-legal repository addresses the standard in the `/demand-draft` skill of its litigation-legal plugin. According to the skill, the perfect-tender rule of U.C.C. § 2-601 applies cleanly to single-delivery goods contracts but does not transfer cleanly to installment contracts, where § 2-612 modifies it.

The skill describes two tests under § 2-612. A buyer can reject a nonconforming installment only when the nonconformity substantially impairs the value of that installment and cannot be cured. A buyer can treat the whole contract as breached only when the nonconformity substantially impairs the value of the whole contract. Returning the flour falls under the first test and cancelling the remaining deliveries under the second, which counsel would assess before sending.